Marisol runs engineering at a travel booking company and is tired of maintaining a router, a planner and six specialist bots. She wants to know what the simpler target looks like. Diane Sarkis's October 22, 2026 Anthropic article, "Building agents: When to fold subagents into your main agent loop," describes it as a single agent loop: one model, one context window, and an open-ended tool loop. Limits live in the harness, the code around the model, as turn and cost budgets and write gates. On each turn the model emits a batch of tool calls. The harness runs them in parallel and hands the raw results back to that same model, which picks the next step: another batch, a question to the user, or an answer. The loop ends when the model answers or reaches a budget. A goal or verifier check may optionally follow the answer.